**Where the model training switch is in a consumer Claude account**

To allow or stop the use of their chats and coding sessions for model training, a user of a consumer Claude plan (Free, Pro or Max, for example) opens Settings and then Privacy. The control found there is an on/off toggle labeled "Help Improve Claude". That label is the name of the model training setting. Even when it is off, Anthropic may use safety-flagged conversations to enforce its policies and for related safety work.